A scholarship-matching service wants its agent to open each award's page to confirm the deadline, about thirty pages per student. The developer assumes that reading a page is free because the company hosts the agent server itself.

On self-hosted Claude Managed Agents, pages are read with `web_fetch`, which the inference provider runs. Each fetch adds a model request, and the inference provider bills the operator for that request. Thirty fetched pages mean thirty additional billed requests per student, on top of the rest of the session.

The estimate should count one extra model request for every page the agent reads, and fetching fewer pages lowers that count. A separate server setting, `web_tools.max_content_tokens`, limits how many tokens of each fetched page the model reads, but each fetch still adds its request.